The k12-check-for-understanding skill, published in Anthropic's k12-teacher-skills repository, restricts what goes into the two files Claude produces for a formative math check. According to its cross-cutting checklist, the student file has only the prompts, the choices or response space, and the name/date line. Neither the student file nor the teacher guide may carry a provenance marker or name a source.